In a wedding-seating planner, the opening exchange is a long guest list, while the second holds reasoning the developer wants to retain. On-demand compaction (beta) in the Claude Python SDK can summarize the first and leave the second whole. `SYSTEM` and `history` come from the conversation, which used these same settings:

```python
common = dict(
    model="claude-fable-5-1",
    system=SYSTEM,
    betas=["compact-2026-09-04", "thinking-binding-controls-2026-08-01"],
    thinking={"type": "adaptive",
              "block_binding": {"prefix_mismatch_behavior": "error"}},
)
summary = client.beta.messages.create(
    **common, max_tokens=16000, messages=history[:2],
    compaction={"type": "summarize"},
)
if summary.stop_reason != "compaction":
    raise SystemExit(f"No summary: {summary.stop_reason}")

history = [
    {"role": "assistant", "content": summary.content},
    *history[2:],
    {"role": "user", "content": "Who sits at table four?"},
]
response = client.beta.messages.create(**common, max_tokens=8192, messages=history)
print(len(response.input_transformations or []))
```

Model, `system`, betas and `thinking` match across calls. The `stop_reason` test confirms that a summary came back. The block goes first as an assistant message, followed by the unchanged kept turn. A printed zero means no thinking block was dropped, so the kept thinking held.